**MCP Apps UI resources in Claude Code resource lists**

MCP Apps UI resources are left out of Claude Code's MCP (Model Context Protocol) resource lists, a change made in version 2.1.281 (September 23, 2026). Two places skip them: the resource list tool and the @-mention suggestions. The resources remain accessible, because reading one by its URI still works.